The MindMeister MCP server is the component that links a user's MindMeister workspace, where their mind maps live, to an AI assistant. The connection carries a condition: the assistant gains its abilities over the workspace, such as building, searching, converting and exporting maps, only after it has been authorized. MindMeister offers this server through its plugin in the Claude marketplace.